**Formatting conventions of claude-for-legal**

The `claude-for-legal` repository sets four formatting conventions in its CLAUDE.md. All JSON files and `.mcp.json` files use a 2-space indent. Every text file ends with a final newline. Trailing whitespace is not allowed. In Markdown tables, pipe-aligned columns are described as nice but not required, while the column count has to stay consistent.